While reviewing a teammate's setup for a brand-new Claude API integration, you notice that the Developer API key was created in the Claude Console with **Not linked** as its **Linked account**. That is the one value new integrations should avoid. A personal key, or a service account key picked by an organization admin, are the alternatives. The type produced by **Not linked** is called a legacy workspace key.